**`"<name>@synced": false` in a project's `.claude/settings.json`**

Placed under `enabledPlugins` in the project's committed `.claude/settings.json`, this key keeps a plugin synced from claude.ai out of that project's Claude Code terminal sessions. `<name>@synced` is the id under which a plugin turned on for a claude.ai account loads.

```json
{
  "enabledPlugins": {
    "<name>@synced": false
  }
}
```

Plugins that an organization marks as required can't be turned off individually.